# The `anthropic_beta_workspace` resource

`anthropic_beta_workspace` is a resource type in the Anthropic Terraform provider (public beta). It represents the same workspace that `anthropic_workspace` manages, together with the arguments still in beta. Its addition is `inference_data_privacy`, which attaches External Storage. One workspace belongs under one of these types, not both.

Only `name` is required. The optional arguments are `betas`, `data_residency`, `deletion_protection`, `display_color`, `external_key_id`, `inference_data_privacy`, `tags` and `user_profile_id`. `display_color` is the hex color code that represents the workspace in the Anthropic Console. `tags` holds user-defined string key-value pairs, and a key may not begin with `anthropic`.

```terraform
resource "anthropic_beta_workspace" "example_beta_workspace" {
  name          = "Workspace Name"
  display_color = "#6C5BB9"
  betas         = ["efs-2026-10-01"]
  tags = {
    env  = "prod"
    team = "platform"
  }
}
```

The `betas` list holds values sent in the `anthropic-beta` header, in addition to the `betas` set on the provider. A change to this list alone updates the resource in place. Should the API stop accepting a value, correct the list and run `terraform apply -refresh=false`.

The value `efs-2026-10-01` is what `inference_data_privacy` needs. That argument sets where the workspace's retained inference data and transcript copies go, and whether Anthropic's human review applies. Without the value in `betas`, an apply that sets the argument fails, and Terraform reads no value for it.

Because the example omits `data_residency`, the defaults apply: `workspace_geo: "us"`, `allowed_inference_geos: "unrestricted"` and `default_inference_geo: "global"`. Removing a `data_residency` block from the configuration later keeps the current value.